**Lever expectations point a direction**

A stated expectation for a Claude API latency lever, such as "a cache read lowers time to first token", gives the direction of the effect. It does not give the size. How many seconds a change saves depends on the model, the workload, traffic load, time of day and the network.